# Decision guide: what the amendment-history skill answers and what it passes on

The amendment-history skill belongs to the commercial-legal plugin in Anthropic's claude-for-legal repository. It reads a base agreement and its amendments and reports how the text changed. Its instructions describe it as "purely historical", and that limit decides which requests it suits.

**You want to know whether a clause was ever amended.** The skill covers this in Mode 2, its provision trace. When no amendment touched the clause, Claude is told to say that the provision has not been modified and that the original language controls, citing the section number, the base agreement and its date.

**You want to know which document wins a conflict.** The skill will not decide between the base agreement and an amendment that contradicts it. Choosing the controlling document in a conflict is legal interpretation, so the conflict is flagged and sent to Legal.

**You want to know what an unclear amendment means.** Expect an exact quotation and a flag for Legal. The skill does not infer a meaning from ambiguous language.

**You want the contract measured against your playbook.** Use vendor-agreement-review, whose job is comparing a contract with the playbook in `~/.claude/plugins/config/claude-for-legal/commercial-legal/CLAUDE.md`. The amendment-history skill makes no such comparison.

**You want a new amendment written.** Drafting amendments is outside this skill.

**You want to know what to do next.** The output ends with the next-steps decision tree defined under `## Outputs` in the plugin's CLAUDE.md. Claude is to adapt its options to the report just produced, starting from five defaults: draft the X, escalate, get more facts, watch and wait, something else. The defaults are not binding, and the choice of branch belongs to the lawyer.